Working for Anthropic came first, then working with Anthropic, and then working with Anthropic's customers. That is the progression Jaclyn Rice Nelson described for Tribe AI, the company she leads as CEO, noting that Anthropic had been among its early customers. Tribe AI is a Claude customer as well as an Anthropic partner, and according to Anthropic's case study it tries patterns on itself and proves them before taking them to clients.